Race-entry forms arrive at a running club's admin tool as A4 scans of 1075x1520 pixels, forwarded to Claude at that size. The developer had been nudging Claude's points by a guessed multiplier to highlight fields on the scan.

An exact calculation replaces the guess. Claude reports pixels in the resized image it processed, so the Python pattern has three steps: recover the resized size, divide to get relative coordinates, and multiply by the original size.

```python
import math

def resized_size(width, height, max_edge=1568, max_tokens=1568):
    def fits(w, h):
        return (
            math.ceil(w / 28) * 28 <= max_edge
            and math.ceil(h / 28) * 28 <= max_edge
            and math.ceil(w / 28) * math.ceil(h / 28) <= max_tokens
        )

    if fits(width, height):
        return (width, height)
    if height > width:
        resized_h, resized_w = resized_size(height, width, max_edge, max_tokens)
        return (resized_w, resized_h)
    aspect_ratio = width / height
    lo, hi = 1, width
    while lo + 1 < hi:
        mid = (lo + hi) // 2
        if fits(mid, max(round(mid / aspect_ratio), 1)):
            lo = mid
        else:
            hi = mid
    return (lo, max(round(lo / aspect_ratio), 1))

original_width, original_height = 1075, 1520
max_edge, max_tokens = 1568, 1568
x, y = 462, 653.5

resized_w, resized_h = resized_size(original_width, original_height, max_edge, max_tokens)
rel_x, rel_y = x / resized_w, y / resized_h
print((rel_x * original_width, rel_y * original_height))  # (537.5, 760.0)
```

These limits are the standard resolution tier's. For a high-resolution-tier model, set `max_edge` to 2576 and `max_tokens` to 4784.